**Reach and limits of write access to Claude Tag domains**

In an organization with many Claude Tag Bundles, several administrators may add domain entries, the rules that allow or block Claude's network requests to particular hosts. The Claude Tag API (beta, for Claude Enterprise organizations only) lets those administrators affect each other's work in two ways, and it stops short in two others.

The first effect comes from the key. An Enterprise Admin API key carrying `write:claude_tag` can permit new hosts, and it can delete block entries regardless of who created them, as long as they aren't read-only. Either action can enlarge the set of services that Claude reaches. For that reason the key should be treated as sensitive and given to few people.

The second effect comes from block entries themselves. Suppose one administrator blocks `uploads.example.com` on port 443 in a Bundle used by a single channel. Another administrator later tries to add a credential for the same host and receives `credential_host_restricted`. The block doesn't have to sit in the Bundle being edited, since a matching block in any of the organization's Bundles triggers the error. The search for the cause therefore spans all Bundles. A credential added before the block is handled differently: it follows the order of precedence, under which a channel's Bundles come ahead of its workspace's and a block entry wins at the same level.

The limits apply at two levels. At the organization level, some organizations are unable to add or update entries, a group that includes those storing data outside the US. At the Bundle level, some Bundles can't be changed by the API and are edited only in claude.ai, for example the Bundle that an on-call setup attaches.